**I keep taking minor updates, so why hasn't my API version changed?**

*Hi! Fairly new to .NET here. I update the `Anthropic` package to the latest minor release whenever one appears, thinking this keeps me on the newest Claude API version. A teammate says it doesn't. What am I missing?*

Your teammate has it right. In the Anthropic C# SDK, the API version is tied to the major version, the first number in a version such as 13.0.0. Your requests use the API version that was current when that major version came out, so minor and patch updates within the same major leave you where you are. To move to a new Claude API version, upgrade the package to a new major version. Version 13.0.0, for instance, was the first to use `2026-10-21`.